**`hookSpecificOutput.updatedToolOutput`**

`hookSpecificOutput.updatedToolOutput` is the field through which a PostToolUse hook in Claude Code replaces a tool's output. Replacing output had previously been possible only for MCP (Model Context Protocol) tools. Claude Code 2.1.121 (April 28, 2026) lifted that limit and let PostToolUse hooks replace the output of all tools by way of this field.